# Agent Skills for Building MCP Servers

An agent skill is a portable set of instructions that gives an AI coding assistant domain knowledge for a particular task. Building a Model Context Protocol (MCP) server involves several design decisions: the deployment model, the patterns used for tools, and authentication. Skills for MCP development encode those decisions, so a coding agent can question the developer about the use case and then scaffold a server that suits it.

The reference set of such skills is the `mcp-server-dev` plugin, kept in the `anthropics/claude-plugins-official` repository on GitHub. It contains three skills that compose with one another: `build-mcp-server`, `build-mcp-app` and `build-mcpb`.

## What a skill consists of

All three skills have the same layout. A `SKILL.md` file sits beside a `references/` folder of supporting material, which includes auth flows, tool-design patterns, widget templates and manifest schemas. The agent reads the reference material on demand.

## Portability

The files follow the open Agent Skills format, so the skills are not tied to Claude Code. Any agent that implements the standard can use them. A developer working in another agent has two routes:

1. Look for the skills in that agent's skills or extensions catalog.
2. Clone the skill directories from `plugins/mcp-server-dev/skills` in `anthropics/claude-plugins-official` into the agent's skills location, taking both `SKILL.md` and `references/` for each skill.